Prophecy DataGPT, a Claude plugin, lists its tools by name, each beginning with `prophecy_`. Among them are `prophecy_ai`, `prophecy_ai_wait`, `prophecy_add_connection`, `prophecy_attach_fabric`, `prophecy_analyze_excel`, `prophecy_audit_chart` and `prophecy_branches`. The list also has `prophecy_create_project`, `prophecy_create_pipeline` and `prophecy_create_tables_from_gem`. Four more are analysis tools: `prophecy_analysis`, `prophecy_analysis_sources`, `prophecy_create_analysis` and `prophecy_delete_analysis`.